**Comparing what a project produced with what its deletion reaches**

In claude.ai's new projects experience, the work done in a project spreads beyond the project itself. The Compliance API's Delete project endpoint, available to Claude Enterprise organizations, deletes the project with its remote sessions, its attachments, and the memory that Claude keeps for it. Four kinds of related content are treated differently, and the degree of certainty differs between them.

| Content | After Delete project | Certainty |
| --- | --- | --- |
| Artifacts published by the project's sessions | Still there | They remain |
| Files that sessions left on a user's computer or a self-hosted runner | Still there | They remain |
| The file a user originally uploaded | May still be there | Can remain |
| The project's scheduled tasks | Some end | Others can keep running |

The first two rows are unconditional. Once a session has published an artifact or left a file on one of those machines, deleting the project does not remove it.

The third row follows from how attachments are stored. When a user attaches a file to a message in the project, the project holds a copy of its own. Two files are therefore involved, and deleting the project, or deleting only that copy, can leave the user's upload untouched.

The fourth row differs because the leftover is active. A scheduled task that the delete did not end can continue to run although its project is gone. The user who owns the task can delete it in claude.ai.

The table is not exhaustive: sessions and chats can also remain.